# Anatomy of an Academy Enrollment object

In the Claude API, an Academy Enrollment records the progress of one organization member in one Claude Academy course. These objects come from `GET /v1/organizations/academy/enrollments`, which takes an Admin API key with the `read:academy` scope. The endpoint serves Claude Enterprise organizations only, and it excludes Claude Platform (Claude Console) organizations and organizations with HIPAA readiness enabled.

Nine fields make up each object, and they fall into four groups.

**Identity.** `type` is always `"academy_enrollment"`. `id` names the enrollment and begins with `acen_`, as in `acen_01HXYZABCDEFGH`.

**The member.** `actor` is a nested object that says whose enrollment this is:

```json
{
  "email_address": "user@example.com",
  "type": "user_actor",
  "user_id": "user_01WxYzAbCdEfGhJkMnPqRsTu"
}
```

The `user_id` starts with `user_`. Further actor types can be added, so a program should look at `actor.type` first and read the remaining fields afterward.

**The course.** `course_id` carries the prefix `acco_`, for example `acco_tk9do23ky8ac`. `course_title` gives the title that the course has now, in English, such as "Claude Code 101". Once a course is no longer offered to the organization, the title is null.

**Progress and time.** `status` describes how far the member got. The fields `created_at`, `updated_at` and `badge_issued_at` are RFC 3339 timestamps, written like `2026-12-08T18:04:10Z`. `created_at` marks the member's first enrollment. `badge_issued_at` marks when the badge for the course was issued, and it stays null for as long as the member has no badge.